Promotion to first host gives an added Docker Compose host of a Claude Enterprise MCP tunnel the first host's certificate authority (CA) and renewal duty. Copy everything in `data/` except `connect-token` from the first host, keeping the same owner and mode. Delete any transfer copy, but keep your backup of `data/`. Move the daily renewal to the promoted host, then create both containers again there. Do this only when removing a first host while keeping added hosts that use its certificate.